**How `forceRemoveDeletedPlugins` identifies removed plugins**

`forceRemoveDeletedPlugins`, when `true` in a marketplace's `marketplace.json`, triggers a comparison each time Claude Code starts a session on a user's machine, once that user's copy of the marketplace has picked up the operator's changes. Claude Code checks what the user installed from the marketplace against two things: the plugin entries and the `renames` map, which records former plugin names. Any installed plugin that is neither listed nor renamed is treated as removed. On v2.1.348 or later, removed plugins stay installed when the user's `github` or `git` source has a `path` other than `.claude-plugin/marketplace.json`.